**Q: Isn't `change.patch` enough per round? Why also keep a whole copy of the prompt?**

A patch shows only what moved in that round. To read the complete system prompt as it stood after round 5 from patches alone, you would have to replay them.

For that reason, each round of hill-climbing a Claude-powered app on a fixed eval also snapshots the full post-change artifact into its round directory, `vN/`. The artifact is whatever you are iterating on, such as a system prompt or a skill file. For a skill file in round 5 you would have both:

```
v5/change.patch
v5/skill.md
```

With the snapshot in place, any round can be inspected on its own.